**The `config` field on environment activities (Claude Compliance API)**

`config` is a summary of an environment's configuration, included on some activities returned by `GET /v1/compliance/activities` in the Claude Compliance API. On `environment_created`, it summarizes the configuration the environment was created with. On `environment_deleted`, it summarizes the configuration the environment had when it was deleted. The `environment_archived` activity has no `config` field; it identifies the archived environment through `environment_id`.